**The Manage memory modal in Claude**

The Manage memory modal displays everything Claude remembers about a user in the legacy memory experience, which a small number of Team and Enterprise organizations still use. It opens from Settings > Your Claude by selecting "Manage" next to Your memory, or, in the older Settings layout, from Settings > Capabilities by clicking "View and manage memory." In it, the user can ask Claude to edit the existing summary. The pencil icon in the lower left corner of the summary adds custom instructions to Claude's memory.